Between lectures, a second-year engineering student wonders whether there is a way for someone like him to get involved with Anthropic. He is enrolled as a student and doesn't represent his university's administration, so a page about institutional partnerships seems at first to be meant for other people.

Anthropic's education contact page, at https://claude.com/contact-sales/education-plan, does address students directly. Under the label "For students:" it lists two options. The first is "Apply to be a Claude Campus Ambassador." The second is "Sign up to be a Student Builder." The verbs differ: a student applies for the Claude Campus Ambassador role and signs up to be a Student Builder. The engineering student can go to that page, read the two entries, and choose the one he wants to pursue.